**Are all the fields under `limited` networking mandatory in Claude Managed Agents? I copied this block and want to trim it.**

```json
{
  "networking": {
    "type": "limited",
    "allow_package_managers": true,
    "allow_mcp_servers": true,
    "allowed_hosts": ["api.example.com"]
  }
}
```

None of the three opt-in fields is required. The block is a deny-by-default policy with three openings: package registries, the agent's configured MCP servers, and the single host `api.example.com`. An omitted boolean flag stays `false`.

Check the consequences before deleting a line. Without `allow_package_managers`, `packages` fails with a 400. Without `allow_mcp_servers`, each declared MCP server's domain must appear in `allowed_hosts`, or session creation fails with a 400. With no hosts listed, `web_search` and `web_fetch` return no search result or page.